**Writing error handling here. Should `model_request_failed_error` go in my "scripts are dead" branch or my "turn stopped" branch?**

On the primary thread of a Claude Managed Agents (beta) session with async tools, the two documented causes of `model_request_failed_error` belong in the "turn stopped" branch. Each is an `exhausted` error from a model request, that is, a `session.error` whose `retry_status` has the type `exhausted`, and so each is a stop.

After that kind of stop on the primary thread, the agent's scripts can still run new calls, and your next message leaves the scripts open. The thread stays `running` while they work, so runtime accrues. Interrupt the agent if you want to end them.